**`otlpEndpoint` under protocol substitutions**

`otlpEndpoint` is the collector address for the OpenTelemetry export of Claude Desktop on third-party (3P), and it stays the same when a stream uses a different protocol than `otlpProtocol` specifies. Such substitutions, like the `claude-desktop` app stream always using `http/json`, change the protocol only. If `otlpProtocol` is `grpc` and the endpoint is the collector's OTLP/gRPC receiver, conventionally port 4317, a stream that exports over HTTP never reaches the collector. This configuration has that problem:

```json
{
  "otlpEndpoint": "https://otel-collector.example.com:4317",
  "otlpProtocol": "grpc"
}
```